Completeness of a traceability file, the YAML mapping of requirements to conformance checks, has a fixed definition in SEP-2484, the Model Context Protocol (MCP) proposal created 2026-03-27. Every MUST, MUST NOT, SHOULD and SHOULD NOT in the SEP's Specification section must have a row, and so must the RFC 2119 equivalents SHALL, REQUIRED and RECOMMENDED. MAY requirements need no row. Checks covering SHOULD-level requirements report as warnings, not failures.